`runner.params()` and `runner.setNextParams()` are the read and write methods for request parameters on the Java SDK's tool runner, a beta helper for the Claude API that automates the tool-calling loop. The first returns the current parameters, and the second replaces them for the next iteration. Calling `setNextParams()` inside the loop has further effects: the runner skips its automatic append, drops the message it just yielded, and sends the new parameters unchanged in the following request.

```java
runner.setNextParams(runner.params().toBuilder()
    .maxTokens(2048)
    .build());
```